The modernize-preflight command of the code-modernization plugin attaches a warning to Check 7, its test of whether legacy code is protected from edits, whether the status is ✅ or ⚠️. A permission deny rule covers Claude's file tools and the shell commands it recognizes (`sed`, `tee`, `> file`), but not a script that opens the files itself. The command names the operating system as the hard guarantee: a read-only mount, or a sandbox that blocks shell writes.